An administrator who inherited a hospital supplier's device profiles finds an IPv6 setting for Claude's desktop app spelled one way in an old profile and another way in a newer one. He wonders whether one is a typo, and which is safe for a fleet with mixed app versions.

Both spellings are real. In Claude Desktop on 3P, the third-party deployment, `workspaceVmIpv6Enabled` is the boolean key that gives the workspace VM an IPv6 address on macOS and Windows. Before Claude Desktop 19.28495.0, its name is `coworkVmIpv6Enabled`. Later versions read both names.

The old profile therefore keeps working after laptops update, and he has no need to rush a rename. While some machines still run a release earlier than 19.28495.0, `coworkVmIpv6Enabled` is the name that both the older and the newer versions read.